An engineering manager, Dev, has been asked to add a procurement scenario to next month's agent training. He has scattered notes on a vendor list, a prompt and a tricky invoice, but no order in which to tackle them.

The anthropics/agent-sdk-workshop repo, built around the Python Claude Agent SDK, calls such an exercise a breakout: attendees assemble pre-built tools and sub-agents into an agent. Adding one takes six steps, in this order:

1. Copy `extend/_template/` to `02-breakouts/your-name/`.
2. Write mock data JSON matching the shapes in `freeform/data/README.md`.
3. Fill in `config.py` with a starting `TOOL_CATEGORIES`, `SUBAGENTS` and `SYSTEM_PROMPT`.
4. Design an edge case, a scenario where the obvious move is wrong.
5. Write the README with the scenario, test prompts and "what to tinker with".
6. Add the breakout to the table in `02-breakouts/README.md`.

Dev's vendor list goes into step 2, his prompt into step 3 and the invoice into step 4.